Registering an AWS KMS key as an organization's CMEK external key config takes one short Terraform block with Anthropic's provider. The key's full ARN goes in `kms_arn`, nested under `aws`, which is nested under `provider_config`. In the documented example below, the ARN is only a sample, and the block's resource type is `anthropic_external_key`.

```terraform
resource "anthropic_external_key" "example_external_key" {
  provider_config = {
    aws = {
      kms_arn = "arn:aws:kms:us-east-1:111122223333:key/abcd1234-5678-90ab-cdef-000011112222"
    }
  }
}
```